In two SDK languages, C# and TypeScript, support for Claude Platform on AWS ships as a package of its own. To write `new AnthropicAwsClient()` in C#, first run `dotnet add package Anthropic.Aws`. To write `new AnthropicAws()` in TypeScript, run `npm install @anthropic-ai/aws-sdk` and bring the class in with `import AnthropicAws from "@anthropic-ai/aws-sdk"`.